A solo maintainer has a vendor connection working on the happy path and wants proof that it survives bad conditions before sending it for review.

Anthropic's October 27, 2025 article "How to integrate APIs seamlessly" recommends asking Claude Code, its agentic terminal tool, to generate and run tests that verify edge-case handling once the integration is implemented. Its example prompts are:

- "Create tests that reproduce this rate limit scenario"
- "Generate contract tests for schema validation"
- "Run tests for authentication refresh during long operations"

After the tests pass, one more prompt covers the release step, where PR means pull request:

```
> Commit these API changes and open a PR
```

According to the article, Claude Code then generates descriptive commit messages and writes a clear PR description linking the changes and the test coverage.